**Q: Odd one. In GitHub Actions, with Anthropic workload identity federation, my first `ant beta:organization retrieve` authenticates. The next step, `ant beta:organization:users list`, uses the same token file and doesn't. What differs?**

The JWT in the file has most likely been used up. By default, a JWT carrying a `jti` claim is accepted only once, and GitHub Actions tokens carry one. Your second command is a new process presenting the same JWT.

One fix is to write a fresh JWT to the path in `ANTHROPIC_IDENTITY_TOKEN_FILE` before each new process. A long-running process also needs a fresh JWT there before each refresh.

For a sequence of `ant` commands like yours, a federation profile is the better fit, because it saves the access token between commands.